**Out-of-seats error after fixing Okta email mappings for Claude**

New logins can fail with an out-of-seats error even though the Okta SCIM and SSO email mappings now agree. In a Claude Enterprise plan or Console organization, this happens when seats provisioned earlier under incorrect emails take up every contracted seat. Nobody can use those seats, and the Support team handles deprovisioning them; affected people may then need a fresh invitation or re-provisioning under their corrected address. These leftover wrong-email seats are called ghost accounts.